An onboarding email for a school-timetabling product tells "whoever set up the account" to connect the district's Claude organization so the district pays for its own usage. Often that person is a teacher, and the connection never gets made.

The cause is a role requirement in Linked billing, the Claude Platform OAuth feature through which customers pay for a product's Claude usage from their own organization. Approving an OAuth app takes the Admin role or the Billing role in the customer's Claude organization. A person who holds neither can't approve, whatever their standing in the timetabling product.

The fix is to address the email to someone with one of those two roles and ask that person to click the "Link your Claude organization" button. Claude Platform OAuth is in beta, might not suit production use, and can change in behavior.